**Checking an environment's backlog with AWS credentials**

Kwame's retail company uses Claude Platform on AWS. He copied a colleague's backlog-check command, which points at `api.anthropic.com` with a bearer key, but what he holds are an AWS access key, a secret key and a session token.

On Claude Platform on AWS, the beta Get Queue Statistics call goes to a regional AWS host and is signed with SigV4, the AWS request signature:

```bash
curl https://aws-external-anthropic.$AWS_REGION.api.aws/v1/environments/$ENVIRONMENT_ID/work/stats \
    -H 'anthropic-version: 2026-10-21' \
    -H 'anthropic-beta: managed-agents-2026-04-01' \
    --aws-sigv4 "aws:amz:$AWS_REGION:aws-external-anthropic" \
    --user "$AWS_ACCESS_KEY_ID:$AWS_SECRET_ACCESS_KEY" \
    -H "x-amz-security-token: $AWS_SESSION_TOKEN" \
    -H "anthropic-workspace-id: $ANTHROPIC_AWS_WORKSPACE_ID"
```

The region appears in both the hostname and the signing string. Kwame's key pair goes to `--user`, his session token to `x-amz-security-token`, and his workspace ID to `anthropic-workspace-id`. The response holds the work queue statistics for the environment.